Hours of investigation shrink to minutes, Anthropic says, when an AI agent does the tracing that precedes a code change. Developers normally spend that time following function calls, data flow and dependencies, because even a simple feature might reach dozens of files, from the API endpoint, data models and validation logic to database queries, frontend components and tests. An agent follows a user action from frontend to database, finds each place a changed data structure affects, and knows which tests to update. Removing this cognitive overhead is the explanation for the speed gains given in Anthropic's article on transitioning to agentic coding.